A climbing gym's route-planning tool got a new worker machine two days ago, with its own freshly created credential. Today the team restored a week-old backup of self-hosted Claude Managed Agents, and that credential is nowhere in the key list.

Environment keys, which workers use to authenticate, exist in the restored database only if they existed when the backup was taken. Keys created later are gone. For a worker that the team runs itself, the fix is a new key from `cma-server-admin mint-key`, run from the old archive's top directory against the restored server:

```bash
echo "$ANTHROPIC_API_KEY" | ./cma-server-admin mint-key \
  -base-url http://127.0.0.1:8400 -env env_01595EKxaaTTGwwY3kyXdtbs -key-file -
```

The team substitutes its own environment ID in `-env`, pipes in `$ANTHROPIC_API_KEY` for `-key-file -`, and gives the new key to the worker.